**Q: I'm new to this and want to be ready. Besides what our company does, what will Part 1 of the commercial-legal cold-start interview ask me?**

Expect two more clusters of questions early in Part 1, which the Commercial Counsel plugin's cold-start-interview skill (anthropics/claude-for-legal) tells Claude to ask conversationally, one cluster at a time. The first is about who you are: company name and entity type, the size of the contracts team, and who the GC (general counsel) is. The second is about incoming work: rough contract volume, the mix of contract types, whether you negotiate on your paper, theirs or both, whether negotiation is light, heavy or effectively clickthrough (signed without negotiating), and how long a typical deal takes from first draft to signature.